# Output types in a Rust MCP server

A tool in the Model Context Protocol (MCP) is a function that a language model can call with the user's approval. The example weather server written in Rust on the `rmcp` crate (version 3.4, which needs Rust 1.88 or higher) has two tools, `get_alerts` and `get_forecast`. Each one answers with human-readable text and, next to it, structured content. The developer describes that structured content with ordinary Rust types.

```rust
#[derive(Debug, Serialize, JsonSchema)]
pub struct Alert {
    /// The kind of weather event.
    event: String,
    /// The area the alert covers.
    area: String,
    /// How severe the event is.
    severity: String,
    /// What is happening.
    description: String,
    /// What people in the area should do.
    instructions: String,
}

#[derive(Debug, Serialize, JsonSchema)]
pub struct Forecast {
    /// Latitude the forecast is for.
    latitude: f32,
    /// Longitude the forecast is for.
    longitude: f32,
    /// The forecast periods, soonest first.
    periods: Vec<Period>,
}
```

The `JsonSchema` derive lets the server advertise a type's shape as the tool's output schema. The `///` comments have a job too: each one becomes the description of its property in that schema, so "How severe the event is." documents `severity`.

The two tools illustrate two shapes. `get_forecast` returns one object, a `Forecast` holding the coordinates and a list of `Period` values with the soonest first. `Period` is another output struct, with a name, temperature, wind and detailed forecast. `get_alerts` returns a list of `Alert` values, each made of five strings. Because its output schema is declared as `Vec<Alert>`, the `structuredContent` of the result is a JSON array at the top level, with no object wrapped around it. MCP revision 2026-07-28 is the first revision that permits a top-level array there.